List Federation Rule Workspaces is the Claude API beta organization endpoint for listing the workspaces of a given federation rule. It is called as:

```
GET /v1/organizations/federation_rules/{federation_rule_id}/workspaces
```

The request needs an OAuth access token that has the `org:admin` scope. Admin API keys are not an accepted credential here. The path is identical to that of the add operation, which uses `POST` instead of `GET`.